**Sending a test span from the shell on the Claude API**

To trigger one test span from a terminal, put the telemetry destination's ID in `DESTINATION_ID` and an API key in `ANTHROPIC_API_KEY`, then send a POST that has no body:

```bash
curl https://api.anthropic.com/v1/organizations/telemetry_destinations/$DESTINATION_ID/test \
    -X POST \
    -H 'Content-Length: 0' \
    -H 'anthropic-version: 2026-10-21' \
    -H "Authorization: Bearer $ANTHROPIC_API_KEY"
```

This curl command invokes Test a Telemetry Destination, a beta organization endpoint of the Claude API.